**Q: I'm new to Anthropic Sandbox Runtime (srt). If I don't configure anything under `filesystem`, what can a sandboxed process do with my files?**

It can read broadly but write almost nowhere, because srt treats the two operations with different patterns. Reads follow a deny-then-allow pattern: everything is readable by default, you block paths with `denyRead`, and you reopen parts of them with `allowRead`. Writes follow an allow-only pattern: they are denied by default, and you open paths with `allowWrite`. So with empty lists, reads are unrestricted, while writes go only to a few built-in locations such as `/tmp/claude`.

```json
{
  "filesystem": {
    "denyRead": [],
    "allowWrite": []
  }
}
```